Anthropic's sample webhook handler for self-hosted Claude Managed Agents workers (beta) provides no isolation between sessions. Every work item it claims from the queue runs inside the same process, and items that arrive through separate webhook deliveries run at the same time. Those sessions all see one filesystem, which includes the `/workspace` working directory and `/mnt/memory`. Watch for the case in which several sessions attach the same memory store, because such sessions need to be isolated from one another under this handler.